**400 on saving a coordinator whose workers look valid**

Each worker was created successfully, yet creating or updating the Claude Managed Agents (beta) coordinator that lists them returns a 400 validation error. One thing to compare is the inference geography on every agent involved. The team is accepted when the coordinator and all roster members share one value, or when none of them sets any. A worker that differs from the coordinator, in value or in being pinned at all, breaks the rule. The field holding that pin is `model.inference_geo`.